In-house counsel at an outdoor apparel company finishes reading a first-pass check on a proposed brand name and wants to see the options for what to do now, without having the choice made for her.

The `clearance` skill in the ip-legal plugin of Anthropic's claude-for-legal repository tells Claude to end its trademark triage with a next-steps decision tree, following the `## Outputs` section of the plugin's CLAUDE.md practice profile. Five default branches exist: draft the X, escalate, get more facts, watch and wait, and something else. The skill calls these "a starting point, not a lock-in," and Claude is to customize the options to what the triage just produced. The division of labor is stated directly: "The tree is the output; the lawyer picks."